A consultant preparing a client presentation needs two things from a Tableau chart: the numbers behind it and a picture of it. Some of the charts he relies on are versions customized from the standard ones, and he wants to know whether the Tableau plugin for Claude covers those too.

The plugin, made by Tableau, has one group of tools for views and another for custom views. The view tools are:

```
list-views
get-view
get-view-data
get-view-image
```

The custom view tools are:

```
list-custom-views
get-custom-view-data
get-custom-view-image
```

By name, each group has a listing tool, a data tool and an image tool, and the view group also has `get-view`. For his slides, the consultant looks to `get-view-data` and `get-view-image`, or to `get-custom-view-data` and `get-custom-view-image` for the customized versions.